A freelance web developer named Tobias has opened his repository's secrets page and is unsure what to put there so that his GitHub workflow can reach Claude. He pays for a Max subscription and wonders whether that gives him another route besides an API key.

In the manual direct-API setup of Claude Code Action, the GitHub Action that brings Claude Code to pull requests and issues, authentication comes from one of two repository secrets. `ANTHROPIC_API_KEY` is used for API key authentication. `CLAUDE_CODE_OAUTH_TOKEN` is used for OAuth token authentication, and Pro and Max users can generate that token by running a command locally:

```
claude setup-token
```

As a Max user, Tobias can run the command on his own machine and save the result as `CLAUDE_CODE_OAUTH_TOKEN`. The two secrets are alternatives, so he needs only one of them.